**What a decrypting gateway learns during tunnel setup**

A manufacturing firm is wiring a maintenance-log MCP server into Claude Enterprise with an MCP tunnel. During review, a colleague asks the developer a plain question: the company gateway decrypts outbound traffic, so which secrets can it see while the tunnel is being set up, and what could someone do with them?

The gateway is an HTTP forward proxy that intercepts TLS, and such a proxy can read any setup token. The setup token is the tunnel token that accompanies the requests of the setup component in the tunnel stack. Whoever holds a setup token can add a certificate authority (CA) to the tunnel or revoke one.

Exempting the tunnel client from inspection doesn't change this. In that arrangement the forward proxy still sees the setup component's requests and its setup token, so the developer lists that exposure in the review under either inspection choice.